How many of last night's menu translations worked? The product manager at a restaurant-booking app wants that number each morning, and the developer currently gets it by downloading the whole output and tallying lines with a throwaway script.

The Message Batches API already keeps the tally. Each Message Batch, a group of Messages requests processed asynchronously, carries a `request_counts` object. It counts the requests still processing along with the requests that have each result type: `succeeded`, `errored`, `canceled`, and `expired`. For a newly created two-request batch it looks like this:

```json
"request_counts": {
  "processing": 2,
  "succeeded": 0,
  "errored": 0,
  "canceled": 0,
  "expired": 0
}
```

One retrieval call in the Python SDK returns it, with no results download:

```python
import anthropic

client = anthropic.Anthropic()
message_batch = client.messages.batches.retrieve("msgbatch_01HkcTjaV5uDC8jWR4ZsDV8d")
print(message_batch.request_counts)
```